An infrastructure engineer has inherited a Terraform configuration from a colleague. She wants to see which vaults her team has, and to use that list elsewhere in the configuration without changing any of them.

The Anthropic Terraform provider, installed from the address `anthropics/anthropic`, has a data source for this, named `anthropic_beta_vaults`. It lists vaults and returns them in `items`, a read-only attribute that holds a list of vault objects. Its three arguments, `betas`, `include_archived` and `max_items`, are all optional, so an empty block is enough:

```hcl
data "anthropic_beta_vaults" "all" {}

output "vaults" {
  value = data.anthropic_beta_vaults.all.items
}
```

The provider manages an Anthropic organization and Claude Managed Agents resources as code. It is in public beta, and Anthropic warns that there may be breaking changes that require updates to a configuration.